**Worked example: tracing a database decision with Enterprise Search**

Suppose an engineer needs to know when the team chose to switch to Postgres. Without a unified search, the work matches the pattern that the README of Anthropic's Enterprise Search plugin (in the anthropics/knowledge-work-plugins GitHub repository) names as its motivating problem. The decision is recorded somewhere, whether in a Slack thread, an email chain, a doc or a wiki page, but the engineer has to query each tool on its own, cross-reference what comes back, and hope the right place was among those checked. The README says knowledge workers lose hours every week to this kind of hunt across scattered tools.

With the plugin, which is built primarily for Cowork and also works in Claude Code, the engineer installs it once:

```bash
claude plugin marketplace add anthropics/knowledge-work-plugins
claude plugin install enterprise-search@knowledge-work-plugins
```

The question is then asked a single time:

```
/enterprise-search:search when did we decide to switch to Postgres?
```

In the README's illustration, three searches run. Chat is searched in #engineering and #infrastructure for "postgres", "switch" and "decision". Email is searched for threads with "postgres" in the subject. Cloud storage is searched for docs mentioning database migration. The sample answer reports that the decision was made March 3 in #infrastructure, that Sarah's email on March 4 confirmed the timeline, and that the migration plan doc was updated March 5.

The cross-referencing that the engineer would otherwise do by hand belongs to a skill called Knowledge Synthesis. It combines results from multiple tools, deduplicates information that appears in more than one, attributes each piece to where it came from, and scores confidence based on freshness and authority.